Maintaining her company's internal HTTP wrapper for the Claude API, a backend developer is adding a function that reads trace export settings. Her wrapper's schema makes her mark every header as required or optional and give its type.

The call she is wrapping is Retrieve a Telemetry Destination, `GET /v1/organizations/telemetry_destinations/{destination_id}`, a beta organization endpoint that reads one OpenTelemetry destination. It accepts two optional headers. `anthropic-version` is a string, and the reference examples send `2026-10-21`. `anthropic-beta` is an array of `AnthropicBeta` values. She marks both as optional, typing the first as a string and the second as a list.

A request that sets the version header and leaves out `anthropic-beta` looks like this:

```bash
curl https://api.anthropic.com/v1/organizations/telemetry_destinations/$DESTINATION_ID \
    -H 'anthropic-version: 2026-10-21' \
    -H "Authorization: Bearer $ANTHROPIC_API_KEY"
```